At a drive-through coffee stand, an ordering kiosk asks Claude to suggest a pastry while the car is still at the speaker, so the owner wants replies sooner. The C# developer assumes that any speed option must sit behind a beta client and is preparing to rewrite her calls.

Fast mode in the Claude C# SDK needs no such rewrite. It is turned on by the `Speed` property of `MessageCreateParams` and runs through the regular `client.Messages.Create` call, shown here with `claude-opus-5-5`:

```csharp
var response = await client.Messages.Create(new MessageCreateParams {
    Model = "claude-opus-5-5", MaxTokens = 4096,
    Speed = Speed.Fast,
    Messages = [new UserMessageParam { Content = "Suggest a pastry for an oat latte." }],
});
```

`Speed` is defined in both `Anthropic.Models.Messages` and `Anthropic.Models.Beta.Messages`. Importing both namespaces makes the name ambiguous (CS0104), and this call uses the non-beta one.